A Ruby app for a community bakery co-op lets members ask Claude to tally weekly orders. The developer wants the reply to type itself out, along with the numbers Claude is passing to the adding function.

The beta tool runner in the Claude Ruby SDK executes tools when Claude calls them, and its `each_streaming` method hands the block a stream for each turn.

```ruby
client = Anthropic::Client.new

runner = client.beta.messages.tool_runner(
  model: Anthropic::Model::CLAUDE_OPUS_5_6,
  max_tokens: 1024,
  tools: [CalculateSum.new],
  messages: [{role: "user", content: "What is 15 + 27?"}]
)

runner.each_streaming do |stream|
  stream.each do |event|
    case event
    when Anthropic::Streaming::TextEvent
      print event.text
    when Anthropic::Streaming::InputJsonEvent
      print event.partial_json
    end
  end
  puts
end
```

`CalculateSum` is the app's own tool class. Matching `Anthropic::Streaming::TextEvent` exposes reply text in `event.text`, while `Anthropic::Streaming::InputJsonEvent` exposes fragments of input JSON in `event.partial_json`.